Test logins to a language-learning app fail at the last step: the user approves access with a Claude account, returns to the app, and the authentication library throws out the token.

With Sign in with Claude (a Beta Service), an algorithm mismatch is the thing to check when a library or service rejects the ID token. Anthropic signs each ID token with ES256 or RS256, and the token's header records the algorithm in its `alg` value. The developer reads `alg` from the rejected token's header and compares it with the algorithm that the library expects.

Suppose the header says ES256, the default, while the library expects RS256. The two differ, which identifies an algorithm error. The fix is to set the library to ES256 if it can verify ES256, or otherwise to switch the app to RS256 in the Claude Console.